**Q: We have our own names for things on the floor that nobody outside would use. Will reports from Claude for Manufacturing use generic terms instead?**

They are meant to use yours. Step 5 of the plugin's `onboarding` skill maps vocabulary: Claude captures the plant's own word for each join key, meaning the identifiers used to link records across systems and exports, and for each organizational unit. The goal is that every output speaks the plant's language. The skill describes this as a short step that nonetheless changes every report the plant's people will read. Vocabulary is not taken from a single document; it needs two consistent sources, or Claude asks.